**Automatic mode detection in Claude Code Action**

Claude Code Action (`anthropics/claude-code-action`) decides by itself whether to run in automation mode or interactive mode, so modes need no manual configuration. With a `prompt` input it runs in automation mode and executes immediately, without waiting for @claude mentions. Without a `prompt` input it runs in interactive mode and waits for @claude mentions in comments.

```yaml
# Automation mode - runs automatically
prompt: "Review this PR for security vulnerabilities"
# Interactive mode - waits for @claude mention
# (no prompt provided)
```